**Claude Duet always asks before it sends an email or buys something, so I don't need to think about permissions, correct?**

Not always. Claude Duet (research preview) can get things done in the apps you connect, and it is built to check with you before taking important actions like sending an email or making a purchase. There are exceptions, though. It won't always ask first, and one example is when it runs a task that you have scheduled.

You set the limits on what it can do. Connectors, which link Claude to your apps, come with tools, and you can turn off a connector's tools in your connector settings. Review those settings before you put recurring work on a schedule, since a scheduled run may act without an approval request.